**The dropdown atop the Claude Console's Data retention page confuses me. For encryption keys, do I pick the organization or a workspace?**

That depends on which task you're doing, and setting up customer-managed encryption keys (CMEK) on Claude Platform uses both views. The **Encryption keys** section, where you add and verify keys, is on the Data retention page at `https://platform.claude.com/data-controls/retention#encryption-keys`. When that section isn't showing, select **Organization** from the dropdown menu at the top.

To attach a key, stay on the same page and select the workspace from the dropdown menu. You then choose the key under **Encryption key** (singular). Check which workspace is selected before saving, since attaching a key can't be undone.